Sessions with a grocery price-comparison agent usually end near 60,000 tokens. Its developer switched on automatic removal of old tool output, yet nothing ever gets removed.

The cause is the default threshold. In Claude API context editing (beta header `context-management-2025-06-27`), the tool result clearing strategy `clear_tool_uses_20250919` has a `trigger` option that decides when clearing activates, and it defaults to 100,000 input tokens. Clearing starts only after the prompt exceeds that value, which a 60,000-token session never does. Lowering it fixes the problem, as in this Python request argument:

```python
context_management={
    "edits": [
        {
            "type": "clear_tool_uses_20250919",
            "trigger": {"type": "input_tokens", "value": 50000},
        }
    ]
}
```

The threshold has two possible units, `input_tokens` and `tool_uses`. A developer who would rather start clearing after a certain number of tool interactions can express the `trigger` in `tool_uses` instead.